# Briefing: DXC Technology, Assure and Claude

**The company.** DXC Technology operates core systems used across the global insurance industry. Anthropic's customer case study counts 1,100 customers, ranging from carriers to brokers and third-party administrators, with billions of policies on DXC's platforms. Those platforms touch five to seven trillion dollars in premiums each year.

**The product.** Assure is the orchestration platform that ties DXC's insurance solution portfolio together, and Claude runs inside every one of its layers. When the case study was written, DXC had spent about a year building on the Claude Platform to create it. Assure is API-driven and tied to the existing portfolio, so clients connect without custom setups.

**Reported results.** The case study lists these outcomes:

- Claims document intake backlogs for carriers on DXC's platforms fell from days to minutes or less, and documents are classified in under a second.
- New regulatory rules are embedded in days. That work historically took 12 to 18 months.
- A working version of a complex, regulated benefits calculation was stood up in eight hours and was 80% right on the first pass.

**Why the speed matters.** The case study links faster settlement to lower claim severity. It adds that adjusters can focus their judgment where it matters instead of spreading it across everything.

**Adoption inside DXC.** The insurance business has 14,000 employees, and thousands of them were using the Claude-powered capabilities at the time of the case study. DXC's field development engineers build those capabilities with Claude Code.